**Transcript stores must keep mid-conversation system messages**

Some stores save only user and assistant turns, then regenerate or omit the `role: "system"` messages that were appended along the way. Under preserved thinking on the Claude API those messages belong to the history that each `thinking` block's `signature` records, so they have to be saved alongside the other turns and sent back word for word. This includes sub-agent transcripts. Rewriting one of them in place is diagnosed as `system_block_rerendered`, and losing several is diagnosed as `system_blocks_stripped`.